**I'm about to add an MCP server to my Claude Code plugin and want to review it for security. How does Anthropic's plugin-dev toolkit break that topic down?**

The MCP server types reference in the mcp-integration skill of the plugin-dev toolkit, found in the anthropics/claude-plugins-official repository, sorts its security considerations into three areas. Stdio security applies to MCP (Model Context Protocol) servers that Claude Code runs as local child processes. Network security covers connections to servers over HTTPS or WSS, including certificate checks and token storage. Token management deals with how tokens are supplied, rotated and refreshed, and with documenting the scopes they require. A plugin that combines a local server with hosted ones can be checked against all three lists.